**Review notes on a Claude for Intune rollout plan**

The plan under review comes from an Enterprise plan organization deploying Claude for Intune, the Microsoft Intune-managed Claude app for iOS and iPadOS 18.0 or later.

*Plan: "App protection will apply to company phones only, because personal phones can't be covered."* They can be covered. Intune app-protection policies apply to Claude for Intune on employee-owned iPhones and iPads as well as company-owned ones.

*Plan: "The first employee to sign in will approve the app for the tenant."* Signing in with "Continue with Microsoft" grants no admin consent. A Microsoft Entra admin must grant it in every organization before employees can sign in. It approves the permission used for Intune app protection and registers the app for selection in a Conditional Access policy.

*Plan: "Our Office 365 Conditional Access rule will require app protection."* The app supports Microsoft Entra Conditional Access, but a rule naming only Office 365 or Claude SSO misses it. Target "All resources" with Grant = Require app protection policy, and have Microsoft Authenticator installed on the device.

*Plan: "Assign the app in Intune for unenrolled personal devices."* This step is unnecessary. Employees install "Claude Intune" from the App Store, and the policy applies after sign-in. For an optional Company Portal listing, add an iOS store app assigned as "Available with or without enrollment".

*Plan: "Add the app for enrolled company-owned devices."* Spell out the path in the Microsoft Intune admin center: Apps, "iOS/iPadOS" under Platforms, "+ Create", App type "iOS store app", and a search for "Claude Intune". Then set Minimum operating system to iOS 18 in App Information, add groups under Assignments, review, and create.